**Which Zoom Cobrowse SDK value stays on the server**

The value that signs SDK auth for the Zoom Cobrowse SDK should stay on the server side, according to the Zoom plugin's Cobrowse SDK reference at `partner-built/zoom-plugin` in `anthropics/knowledge-work-plugins`. Two credentials are required for the SDK, one for identity and one for auth signing, and the reference's server-side note names the signing one. In the `.env` file, that signing secret goes by the name `ZOOM_SDK_SECRET`.